**So I have to wait for a ready event before showing the Zoom Contact Center web Campaign SDK? Is that the approach the Zoom plugin for Claude demonstrates?**

Yes, that is the pattern it shows, under the name "Campaign SDK Ready Gate". The code attaches a listener to `window` for the `zoomCampaignSdk:ready` event and calls `show()` only from inside that handler:

```javascript
window.addEventListener("zoomCampaignSdk:ready", () => {
  if (!window.zoomCampaignSdk) return;
  window.zoomCampaignSdk.show();
});
```

The handler adds a second check after the event fires. If `window.zoomCampaignSdk` is missing, it returns early and does nothing. Otherwise it calls `window.zoomCampaignSdk.show()`. The snippet is in the contact-center skill of the Zoom plugin, a partner-built plugin in the anthropics/knowledge-work-plugins repository.